On Monday, Daniel, a sales rep, adjusted how one Claude conversation loads the actions from his linked services. On Tuesday he opened **Settings > Capabilities** and saw that his preference for new conversations had changed as well, although he had never touched that menu.

This is how **Tool access** works. It is the control, reached through **+** in the message box, for when Claude loads connector tools in a chat already under way. The option picked there takes effect in that chat. When the chat is outside a project, the same option also becomes the **Connectors in new chats** setting. A chat inside a project is no guarantee against this, since a change made there can carry over to that setting too.

If Daniel wanted the change for one conversation only, he can reselect his preferred option in the **Connectors in new chats** menu on claude.ai or in the Claude desktop app.